Fatima supports both Windows and Linux developers. On a Windows PC she sees that Claude's provider settings are locked and is ready to call the rollout finished, but she wrote some key names by hand and wants to rule out typos.

For Claude Desktop on third-party (3P), a locked window on Windows doesn't prove that the keys are spelled correctly. A value under `HKLM\SOFTWARE\Policies\Claude` counts as machine policy even when it is misspelled, and it locks the window at **Developer → Configure Third-Party Inference…**. She should export a report from **Help → Troubleshooting → Generate Diagnostic Report** and compare each key's value in `managed-config.txt` with the value she set.

On Linux, where Claude Desktop is in beta, the same file names the mistake: a misspelled key is listed under `Parse errors` as an unrecognized key.